The Output Quality section of an example DCF rubric illustrates that a Claude Managed Agents outcome (beta) can be graded on the structure of the deliverable. The rubric is the markdown document whose criteria a grader scores, and this section sets three requirements for the finished model:

```markdown
## Output Quality
- All figures are in a single .xlsx file with clearly labeled sheets
- Key assumptions are on a separate "Assumptions" sheet
- Sensitivity analysis on WACC and terminal growth rate is included
```